Credential injection in Claude Managed Agents (beta) happens after a request has left the sandbox, and it follows three paths:

- **MCP tool calls** pass through an Anthropic-side proxy, which fetches the credential from the vault and adds it to the outbound request.
- **Git operations on attached GitHub repositories** (`git pull`, `git push`, GitHub REST calls) pass through a git proxy that injects the `authorization_token` of the `github_repository` resource.
- **Environment-variable credentials** show up in the sandbox as opaque placeholders, and the real value replaces them at egress, only on requests to the credential's allowed hosts.